**What does the `sub` value look like in the token Claude Tag sends my gateway, and how do I pull the org out of it?**

In the identity token (a signed JWT) that Claude Tag presents through Federated agent access, `sub` follows the pattern `wimse://identity.anthropic.com/org/<organization ID>/agent/<agent ID>`. With made-up IDs:

```
wimse://identity.anthropic.com/org/org_01Hx7rQkPzT9sN3mVbJw2eYd/agent/cagt_01Mz4kVnXr8TqWb2pLsJ7hYe
```

A gateway or authorization server can avoid parsing the string, because two other claims repeat its parts. `tenant` holds the same value as the `org/` segment (`org_01Hx7rQkPzT9sN3mVbJw2eYd` here), and `agent_id` holds the `agent/` segment (`cagt_01Mz4kVnXr8TqWb2pLsJ7hYe`). Note that `tenant` is your Claude organization ID, not a tenant ID from your cloud or identity provider.